Keeping a long system prompt cached while asking Claude for shorter answers from this turn onward is possible in a single TypeScript request to the Claude API. The unchanging prompt goes in `system` as a text block carrying `cache_control`. The history and the new user message go in `messages`, and the brevity instruction follows them as the last entry, with `role: "system"`. No beta header is involved, but the model has to support mid-conversation system messages; others return a 400. All of it goes through the regular `client.messages.create`:

```typescript
const response = await client.messages.create({
  model: MODEL_ID, // must support mid-conversation system messages
  max_tokens: 16000,
  system: [{ type: "text", text: STABLE_SYSTEM, cache_control: { type: "ephemeral" } }],
  messages: [
    ...history,
    { role: "user", content: userMessage },
    { role: "system", content: "Terse mode enabled - keep responses under 40 words." },
  ],
});
```